**Spot the mistake: four snippets for the Anthropic TypeScript SDK**

**1. Proxy dependency for a Node.js 24 service**

```bash
npm install undici@8
```

*Mistake:* the version. On Node.js 22 and 24, `ProxyAgent` from `undici` 8 is incompatible with the built-in `fetch`, and the SDK relies on that `fetch`. Run `npm install undici@7`, which also provides `ProxyAgent`.

**2. Adding a field to a Messages call**

```typescript
await client.messages.create(
  {
    max_tokens: 1024,
    messages: [{ role: "user", content: "Hello, Claude" }],
    model: "claude-opus-5-6"
  },
  { body: { some_prop: "foo" } }
);
```

*Mistake:* expecting a merge. The `body` request option becomes the entire body, so `model` and `messages` are lost. The `query` option acts alike: it stands in for whatever query parameters the method sends, so repeat those inside it. Extra headers go through `headers`.

**3. Debug output through pino**

```typescript
import pino from "pino";

const client = new Anthropic({ logger: pino(), logLevel: "debug" });
```

*Mistake:* only one of two filters is open. `logLevel` governs what the SDK passes to the logger, and then the logger applies its own threshold. Pino starts at `"info"`, which discards debug messages. Write `pino({ level: "debug" })`.

**4. Proxy in a Deno program**

```typescript
const client = new Anthropic({
  fetchOptions: { proxy: "http://localhost:8888" }
});
```

*Mistake:* this is Bun's form, and proxy options are specific to each runtime. Deno wants an HTTP client object:

```typescript
import Anthropic from "npm:@anthropic-ai/sdk";

const httpClient = Deno.createHttpClient({ proxy: { url: "http://localhost:8888" } });
const client = new Anthropic({ fetchOptions: { client: httpClient } });
```